**`archived_at`, `created_at` and `updated_at` on a session thread (Amazon Bedrock)**

`archived_at`, `created_at` and `updated_at` are the timestamp fields of a session thread object in the beta Claude Managed Agents API on Amazon Bedrock. All three are strings in date-time format. `archived_at` records when the thread was archived and is null if the thread is not archived. `created_at` records when the thread was created, and `updated_at` records its last update.

```json
{
  "archived_at": null,
  "created_at": "2026-03-15T10:00:00Z",
  "updated_at": "2026-03-15T10:00:00Z"
}
```